Giving Claude a role means describing, in the system prompt of a Claude API request, who the assistant is supposed to be. On current Claude models, including Claude 4.6 and later models and Claude Haiku 4.5, a role focuses behavior and tone for the use case at hand. It doesn't have to be long. A single sentence such as "You are a helpful coding assistant specializing in Python." already makes a difference.